A chat bot at a marketing agency nudges colleagues to finish their Claude courses. Its developer wrote the rule as "anyone who isn't mid-course is done," and the bot now congratulates people who dropped out.

Claude Academy enrollments from the Admin API report how far a member got in `status.type`, which has four values:

- `enrolled`: the member enrolled and hasn't started a lesson or taken a quiz on Claude Academy.
- `in_progress`: the member started a lesson or took a quiz.
- `completed`: the member completed the course. This status is final.
- `withdrawn`: the member withdrew from the course.

The bot should congratulate only on an exact match with `completed`, and it can stop reminding that member about that course for good. Anthropic can add statuses, so any value that the code doesn't recognize should be treated as not completed.